For work on inventions inside a Claude conversation, eight tools are available from a single marketplace plugin. Four carry names about listing or getting: `list_inventions`, `get_invention`, `get_invention_template`, and `get_invention_feedback`. The other four carry names about creating, updating, validating and submitting: `create_invention`, `update_invention`, `validate_invention`, and `submit_invention`. The plugin that provides them is Lightbringer, which brings patent and invention management into Claude.